"We delete the output folder between tests, so we're clean," says a developer evaluating a deployment-configuration agent on the Claude API. The agent edits files in a repository, commits changes, exports settings in a shell and writes to a small database.

Deleting one folder falls short of a clean eval trial. The standard is that every (case, rep), meaning each repetition of each test case, starts in a fresh environment. Nothing from a previous trial may remain in any of these places:

- files
- database rows
- git history
- environment variables
- cached results

Here the commits, exported settings and database entries all survive the folder cleanup. They can alter a later case's score or hand the agent a hint. The reset also applies between repetitions of the same case, not only between different cases.